The `Authorization` header carries the access token when a Claude API request is authenticated with credentials from `ant auth login`, the login command of the `ant` CLI. The token is sent as a bearer token, which means that the header value is the word `Bearer`, a space and then the token itself:

```text
Authorization: Bearer <token>
```

Here `<token>` stands for the access token of the login.